**I had Cowork set to "Only on your computer." Where did that setting go, and how do I turn it back on?**

You can't turn it back on. On October 6, 2026, the "Only on your computer" option in Settings > General was removed for Pro, Max, and Ultra plans. From that date, new Claude Cowork tasks on those plans ran in the cloud, meaning on Anthropic's servers, on every surface. No setting remained for choosing where a task runs.

Users who were still set to run Cowork only on their computer were moved to the cloud the next time they opened the Claude Desktop app, and they saw a notice about it. The move needed no setup and offered no way to switch back.